**Q: Just starting with MCP in Ruby. What has the Anthropic SDK added for it, and roughly when?**

Two releases of the Anthropic Ruby SDK laid the groundwork. Version 1.41.0, released on 2026-05-13, added MCP helpers. It also added support for the cache diagnostics beta, which version 1.74.0 (2026-09-28) later reported as generally available.

Version 1.56.0, released on 2026-07-16, added support for MCP Tunnels. That release also included a session delta accumulator, a helper for `agent.message` previews. MCP helpers therefore need 1.41.0 or later, while MCP Tunnels and the accumulator need 1.56.0 or later. MCP tunnels were still labeled beta in version 1.75.0 (2026-09-30).